`platform_vault_archived` is an activity in the Compliance API feed (`GET /v1/compliance/activities`) showing that a vault was archived on the Claude API platform. A vault is a workspace-scoped store for credentials that agents use with external tools, and the credentials inside it were archived together with it. `vault_id` gives the archived vault, e.g. "vlt_01HX...", and the optional `workspace_id` is the tagged ID of the workspace that the vault belongs to.